A customer-managed encryption key (CMEK) is a key that an organization holds in its own AWS KMS, Google Cloud KMS, or Azure Key Vault and that Anthropic uses to encrypt certain data at rest. On Claude Platform, the key brings a data retention requirement at the workspace level: a workspace that has a key attached must retain data.